To stop employees from slipping past a Claude Enterprise or Console organization into free personal accounts when their PingOne or PingFederate login email differs from their SCIM-provisioned email, an admin can block that path in advance. The control lives under the organization's Identity and access settings and is named "Restrict organization creation". Left off, a mismatched person may create a personal account without meaning to, and Claude's Support team then has to be asked to remove it.